**Q: A colleague sent me a finished data pack, and I also need a quick calculation or two. Is the datapack-builder skill in Anthropic's Investment Banking plugin the right tool for that?**

No, both of those fall outside its stated scope. The skill's description says: "Do not use for simple financial calculations or working with already-completed data packs." The datapack-builder skill is for building a data pack, meaning a standardized Excel workbook of financial data, from materials such as filings or offering memorandums. The uses it names are M&A due diligence, private equity analysis, investment committee materials and standardizing financial reporting across portfolio companies.